**Briefing for estimators: what to check on an intake form before `quote-build` runs**

In the claude-for-manufacturing plugin, `quote-build` consumes the intake form produced by `customer-inquiry-intake` in Chain 1, the path from a request for quote (RFQ) to a quote. The intake form contract sets these expectations.

**Approval is read from a field.** `quote-build` looks at `bid_decision_state` and does not guess approval from the surrounding conversation. A form left in `draft` gets quoted only if you say so during the run, and the resulting quote records that it went ahead on an unconfirmed recommendation.

**Your ruling leaves a record.** Any state other than `draft` requires `bid_decision_by`, `bid_decision_at` and `bid_decision_basis`, the last being the inquiry-level and per-line recommendation you ruled on at that moment. A filled `bid_decision_reset` tells you that a confirmation lapsed because re-scoring changed the recommendation, with what changed and when.

**Position in the chain is explicit.** `paused_at_step` is null while the inquiry runs; when it holds a step, `waiting_on` says who or what is awaited, such as *"estimator: Gate 2"*. `gates_passed` lists `gate` (1 to 4), `by` and `at`. A Gate 3 pass applies only to the `lines` and `revision` its entry names.

**Quantity breaks arrive intact.** Ranges and price breaks are never averaged, because setup cost amortizes across quantity and the breaks explain why unit price drops with volume. Averaging would remove what `quote-build` is there to compute.

```yaml
quantities:
  - qty: 100
    uom: each
  - qty: 500
    uom: each
```

**Tolerances from a general note are traceable.** A spec whose `reading_basis` (how its value was read) is `general_note` took the drawing's general tolerance note. The contract treats that as reading, not inferring, and its `source_ref` cites the note along with the feature.